Business Websites by Sitelas is a plugin for Claude aimed at local businesses, and its Claude marketplace listing names four features. It offers quote forms, replies to new enquiries that are drafted in Claude, updates to prices and services made by chat, and the business's own domain. These features are the listing's own description of the plugin.